**Channel member edits** is the Claude Tag setting that controls whether members can edit a Slack channel's instructions for Claude. By default, anyone in the channel who is also a member of the Claude organization can edit them from the **Configure** link in Claude's reply footer. The setting appears under **Channels** on the **Advanced** tab of the **Slack** page, of each workspace's page and of each channel's page in admin settings.